**Experienced TypeScript Agent SDK user here. Does `getContextUsage()` split message tokens any finer, say tool calls versus tool results versus attachments?**

Look at `messageBreakdown`, an optional field of `SDKControlGetContextUsageResponse`, the type that `getContextUsage()` returns. It has seven numeric fields: `toolCallTokens`, `toolResultTokens`, `attachmentTokens`, `assistantMessageTokens`, `userMessageTokens`, `redirectedContextTokens` and `unattributedTokens`.

It also has two arrays. Entries in `toolCallsByType` have `name`, `callTokens` and `resultTokens`, and entries in `attachmentsByType` have `name` and `tokens`. Since the whole field is optional, check for it before use.

```typescript
// q is the Query object that query() returned
const usage = await q.getContextUsage();
for (const entry of usage.messageBreakdown?.toolCallsByType ?? []) {
  console.log(entry.name, entry.callTokens, entry.resultTokens);
}
```